**No eligibility list until the terms are accepted**

Your company can't get Anthropic's eligibility list before it accepts the **Platform Zero Data Retention terms**, so acceptance is one of several things to arrange. You also need credentials, a user profile for every customer you will mark, and your own customer list showing the legal name and primary domain of each company. Separating traffic by workspace adds Legacy ZDR as a further requirement. These are the prerequisites for the end-customer zero data retention (ZDR) eligibility check on Claude Platform.